Diego has just replaced his Claude Code plugin's file-path script with a rule written in English. He wonders whether to copy the old logic exactly, whether to throw the script away, and what to tell the colleagues who share the plugin.

Three tips in the plugin-dev hook migration guide (anthropics/claude-plugins-official) answer him. They concern moving from a command hook, which runs a script, to a prompt hook, which an LLM evaluates.

First, the guide recommends using the migration as an opportunity to enhance validation. Its own file-write example does this: the old script looked only at the path, while the prompt version also considers content and can detect secrets.

Second, it recommends archiving old scripts in case their logic needs to be referenced.

Third, it recommends explaining in the README why the prompt hook is better.